# Worked example: one NVFLARE job and four skills

This hypothetical sequence follows an engineer who has added the NVIDIA FLARE (NVFLARE) plugin from the Claude marketplace. Each request is matched to the skill whose description covers it.

**Request 1: "Turn my manual PyTorch training script into an NVFLARE federated job."** The match is `nvflare-convert-pytorch`. It converts existing plain or manual PyTorch training code, using Client API model exchange, local validation, and job export.

**Request 2: "The job ended with `EXECUTION_EXCEPTION`. Why?"** A question about the cause of a reported failure signal falls to `nvflare-diagnose-job`. The same skill would apply if the job had failed, stalled, timed out, lost clients, or produced suspicious errors. `nvflare-autofl` is the wrong choice here, because its description excludes diagnosis-only work.

**Request 3: "Optimize this job in simulation."** An NVFLARE job now exists, so `nvflare-autofl` fits. It is meant for agent-assisted Auto-FL optimization of an existing job in simulation, POC, or production. It would not have suited Request 1, since the listing says not to use it for code conversion. Deployment setup is excluded as well.

**Request 4: "I stopped the Auto-FL campaign. Write it up."** For a stopped or interrupted NVFLARE Auto-FL campaign, `nvflare-autofl-report` generates a reproducible final report and a literature-outcome synthesis, along with a JSON summary and a refreshed progress plot.